A freelance developer named Tomás types the same line at the bottom of nearly every request to Claude Code: "Use 2-space indentation and prefer named exports." He wonders whether there is a way to have those instructions travel with what he types, without retyping them.

The CLAUDE.md file does exactly that. CLAUDE.md is a Markdown file placed in the project's root directory, which Claude Code reads automatically whenever a session starts, and Claude Code appends the file's contents to the user's prompt. Tomás writes his rules there once:

```markdown
# Code Style
- Use 2-space indentation
- Prefer named exports
```

Because the file's text is added to his prompt, he can type just the task itself, and the style rules reach Claude along with it.